`supplier: azure` is the credential supplier for a self-hosted Claude Managed Agents server whose model gateway checks Microsoft Entra ID tokens against its own app registration:

```yaml
inference:
  credentials:
    supplier: azure
    azure: { scope: "api://11111111-2222-3333-4444-555555555555/.default" }
```

`scope` takes the application ID URI or the application ID of the gateway's app registration, followed by `/.default`. Name only the gateway's own registration there. A token for another resource would let whoever runs the gateway act as the server on that resource.